# How to order a Zoom Contact Center integration

The `build-zoom-contact-center-app` skill, part of the partner-built Zoom plugin for Claude in the anthropics/knowledge-work-plugins repository, gives a common lifecycle pattern for Zoom Contact Center integrations. It has seven steps, listed here in the skill's order.

1. **Initialize platform context.** The skill says to do this early.
2. **Build a channel item.** The identifier depends on the flow. Use `entryId` for chat, video and ZVA. Use `apiKey` for scheduled callback and campaign flows.
3. **Get the service or client instance.**
4. **Register listeners or delegates.** This must be in place before user interaction.
5. **Start the flow.** The skill names three ways to begin: `fetchUI`, `startVideo`, or the web SDK open/show path.
6. **Handle engagement state changes and context switching.** The state changes are `start`, `hold`, `resume` and `end`.
7. **End the flow and release resources.** This step uses `endChat` or `endVideo`, `logout`/`logoff`, and uninitialize/release.

Applied to a video integration, the pattern reads as follows. The developer initializes the platform context, builds the channel item with `entryId` because the channel is video, and obtains the service or client instance. Listeners or delegates are registered next, and only then is the flow started with `startVideo`. While the engagement runs, the integration handles `start`, `hold`, `resume` and `end`. It closes with `endVideo`, then `logout`/`logoff` and uninitialize/release.

For a scheduled callback, step 2 changes: the channel item is built with `apiKey` in place of `entryId`.